`values.yaml` is where a Helm install of a Claude Enterprise MCP tunnel pins the images that you built with a forward proxy's certificate authority (CA). Set `repository` and `digest` under `gateway.image` for `tunnel-gateway` and under `tunnel.client.image` for `tunnel-client`, inside the existing `gateway` and `tunnel` keys. Also list a pull Secret under `imagePullSecrets` and create it before deploying. Render the chart, and confirm that the images show your digests.

```yaml
gateway:
  image:
    repository: registry.example.corp/tunnel-gateway
    digest: <your-gateway-digest>
tunnel:
  client:
    image:
      repository: registry.example.corp/tunnel-client
      digest: <your-client-digest>
```